**Q: After I resumed a Claude Code session with `--continue`, the commit SHA from my hook was yesterday's. Don't hooks re-run on resume?**

Not for past turns. Claude Code saves the text a hook injects through `additionalContext` in the session transcript. For mid-session events like `PostToolUse` or `UserPromptSubmit`, resuming with `--continue` or `--resume` replays that saved text rather than running the hook again, so values like timestamps and commit SHAs become stale.

`SessionStart` hooks are the way to refresh such values, because they do run again on resume. Their `source` is set to `"resume"`, or to `"fork"` if you added `--fork-session`. Return the current SHA from a `SessionStart` hook to give Claude an up-to-date value.